To see which clients use its AI drafting feature most, a freelance translation bureau counts the words in every prompt and reply. The developer also invents a reference number for each call and guesses from the text how a reply ended.

The Claude Messages API already returns this information alongside `content`:

```json
{
  "id": "msg_018gCsTGsXkYJVqYPxTgDHBU",
  "type": "message",
  "role": "assistant",
  "content": [
    {"type": "text", "text": "Sure, I'd be happy to provide..."}
  ],
  "model": "claude-opus-5-6",
  "stop_reason": "end_turn",
  "stop_sequence": null,
  "usage": {"input_tokens": 30, "output_tokens": 309}
}
```

The `usage` object reports `input_tokens` and `output_tokens`, which replace the word counts in the per-client tally. The `id` can serve as the reference number, and `model` records which model answered. `stop_reason`, here `"end_turn"`, takes over from the guesswork, and `stop_sequence` is `null` in this example. The two remaining fields are fixed labels: `type` is `"message"` and `role` is `"assistant"`.